A column with less than 80% non-null values is rated Sparse and colored Red, since it may not be usable without imputation. Between 80% and 95% it is Incomplete and Orange, which calls for understanding why values are missing and whether that matters. From 95% to 99% it is Mostly complete and Yellow, a prompt to investigate the nulls, and above 99% it is Complete and Green. This four-color scale is the completeness score used by `/explore-data`, a skill in the data analyst plugin in Anthropic's knowledge-work-plugins GitHub repository.